**Claude Science's auto-review found problems in my analysis but didn't fix any. I did send a follow-up while it was going. Related?**

Yes, that's the cause. Auto-review has Claude check its work after an analysis in which it ran code, and Claude normally tries to fix serious mistakes afterward. If you send a message while a review is running, Claude doesn't fix what it finds.

Look at the line under Claude's answer, which shows the review's progress and how it ended. To have Claude fix what the latest review found, select **Fix all** on that review's line. Any fix counts toward your usage, as the review does.